**`AnthropicBedrock` requires a region**

`AnthropicBedrock` and `AsyncAnthropicBedrock`, the Bedrock clients of the Anthropic Python SDK, need an AWS region in version 1. If none can be found, constructing the client raises a `ValueError`. The `0.x` releases logged a warning in that case and silently used `us-east-1`. Supply the region with `aws_region=`, export `AWS_REGION`, or configure the AWS profile.

```python
# Before: implicitly us-east-1 if nothing was configured
client = AnthropicBedrock()

# After
client = AnthropicBedrock(aws_region="us-east-1")
```